**Can an admin be locked out?**

Yes. Being an organization admin, or an owner in Claude Enterprise, doesn't get someone past an address restriction on a Claude organization. From an unlisted network they see **Your current network can't access this organization**, the same page title that other people see. An optional way back in exists to prevent lockout, and it opens nothing beyond the allowlist settings. This behavior belongs to the IP allowlist, a beta feature that admits only trusted IP ranges.